`ingress` in the Claude Gateway Terraform (Cloud Run) example of anthropics/claude-code defaults to internal-only, so the service has no public URL:

```hcl
ingress = "INGRESS_TRAFFIC_INTERNAL_ONLY"
```

The reason is that Claude Code's `/login` only accepts gateway hosts on private addresses, which means public ingress cannot serve clients. As a consequence, the two-pass OAuth bootstrap has to be completed from inside the VPC or from a corporate network connected through Private Service Connect (PSC).